**My old script passes `role_arn` and `region` when it creates an AWS external key for our Claude organization. I believe both are required, so I've kept them. Correct?**

Neither one is required. In the AWS `provider_config` of `POST /v1/organizations/external_keys`, `role_arn` (an IAM role ARN) is deprecated. The Claude API ignores it, and you should remove it from the request. The `region` field still works but is optional: if you omit it, the AWS region is derived from `kms_arn`. That leaves a minimal config of two fields:

```json
{
  "provider_config": {
    "type": "aws",
    "kms_arn": "arn:aws:kms:us-east-1:111122223333:key/abcd1234-5678-90ab-cdef-000011112222"
  }
}
```